An admin on Claude Platform on AWS fills in the **Request higher limits** form in the Claude Console, sends it, and gets an error. A colleague never sees the button, only **Contact sales**, and nothing explains why. Missing IAM actions can cause both symptoms, since the feature runs through the AWS gateway under the signed-in principal. Sending requires `aws-external-anthropic:CreateAccountRateLimitIncreaseRequest`, and seeing the button requires `aws-external-anthropic:ListAccountRateLimitIncreaseRequests`.